**Q: I need to write up a plan for comparing many latency fixes on our Claude API workload. What belongs in it?**

About a screenful covers it. The plan for a measured latency search, the staged comparison of latency changes on an eval, states what will run, in what order, how long it takes, the price as a range, and what you will have at the end.

It also lists the levers, meaning the changes that could cut the wait. Include every lever that fits the workload's shape, any that the user has named, and any newer ones. Each lever left out gets its own line with the reason written beside it.